**Building a dashboard that only displays our Claude Tag channels and workspaces. What's the minimum permission its key needs?**

It needs the `read:claude_tag` scope. The Claude Tag API (beta, for Claude Enterprise organizations only) splits permissions in two: `read:claude_tag` for a read and `write:claude_tag` for a change. A display-only dashboard makes reads, so an Enterprise Admin API key with the read scope covers it.

If you later add an edit button, those requests need a key with `write:claude_tag`. When a key lacks the scope that an endpoint requires, the response is `403` with the code `api_key_scope_missing`:

```text
the API key lacks the scope this request needs: `read:claude_tag` for a read, `write:claude_tag` for a change
```

The fix is to use a key that has the right scope.